Two Opus versions gave different answers to the same caching question on the Claude API. With pauses before 5% or 10% of turns, Claude Opus 5.5 sessions ran 8% to 18% cheaper than on the 1-hour prompt cache (roughly 10% to 15% after removing noise between sessions), while Claude Opus 5 sessions showed no measurable change. The technique Anthropic measured is the keep-alive request: a `max_tokens: 1` call that refreshes the 5-minute cache. Developers on Claude Sonnet 5 or Claude Opus 5 should choose the 1-hour duration instead of it.